**Eight tools to investigate, four to decide**

Adjudicating an auto claim means gathering facts and then recording a verdict. For gathering, Claude can pull the claim (`get_claim`), the policy (`get_policy`), prior claims (`get_customer_history`), the itemized estimate (`lookup_repair_estimate`), fraud scoring (`check_fraud_signals`) and photo metadata (`get_damage_photos`). It can also compute the payment (`calculate_payout`) or ask the insured for paperwork (`request_docs`). Four further tools approve, deny, route to a supervisor or refer to the fraud unit, and they end the run. That split of eight plus four makes up the 12 tools of the example claims agent in the Claude Cookbook's Cost Optimization guide.